**Why an investigation review over-includes on purpose**

"It is better to surface a false positive than to miss a significant item": that trade-off governs document review in the internal-investigation skill of Anthropic's claude-for-legal employment-legal plugin. To act on it, the skill gives Claude seven written pull criteria, tuned to be slightly aggressive, and has it apply them to any batch of documents. A single match brings a document to the attorney's attention as a surfaced item. One exception exists. Criterion seven concerns a document that earlier accounts referred to but that has not turned up, and its result is an evidentiary gap entry.